**Running an Agent SDK session in a chosen directory**

By default, a Claude Agent SDK session works in whatever directory your own process is using. If the agent should operate on a repository stored elsewhere, name that path in the options you pass at startup, through the `cwd` field of `Options` (TypeScript) or `ClaudeAgentOptions` (Python). An agent that later has to run in a different directory needs a new session, started with the new path in `cwd`.

```python
from claude_agent_sdk import ClaudeAgentOptions

options = ClaudeAgentOptions(
    cwd="/path/to/repo",
)
```